Financial firms may run COBOL systems that still work yet are very difficult to maintain. Anthropic's financial services guide to building autonomous AI agents says AI agents help modernize them gradually without putting critical operations at risk. Business logic is to be kept intact, so converting syntax is only part of the work: Claude agents also grasp embedded functionality, handle version control and produce test suites. The guide terms this COBOL to modern language translation.